Suppose Claude restructured a spreadsheet and you want the old state back. If only the latest change is wrong, Undo reverses it. For something further back, restore a prior version through File, Version history, See version history. These ordinary Google Docs, Sheets, and Slides tools work because the beta Claude for Google Workspace extension records its changes as normal edits in the file's history.